An agent in a Zoom cobrowse session should receive exactly one PIN, shown in the UI as a single explicit value such as **Support PIN**. Provisional PINs from backend or session placeholders should be neither displayed nor trusted, the Zoom plugin's get-started guide warns. The value to display and hand to the agent flow is the one that the customer side of the Zoom Cobrowse SDK delivers through its `pincode_updated` event.